**Access hasn't updated just after a Claude Enterprise role edit**

An admin edits a role's connector permissions, and a member reports a few minutes later that nothing looks different. This can be normal in Claude Enterprise. The member should try refreshing the browser, which is sometimes needed for new access to show. The edit may also still be taking hold, since custom role changes, connector permissions among them, can need as long as 15 minutes.